# Decision Guide: What to Do With Evals You Already Have

The Baseline step of Anthropic's single-agent-loop-kit skill tells Claude how to treat each kind of eval it finds before any subagent is folded. A fold turns a subagent into a skill and tools inside the main agent. Places to search include dashboards, golden sets, labelled transcripts, CI jobs, eval directories and test suites that call the agent. For each find, record what it measures and whether its scope is the full system or one subagent.

**Does it check that the request actually got done, end to end?** Use it as the main metric. Ask the person which eval is the main metric, and settle that before spending money.

**Is it a rubric on the final answer?** Use it. It is a good starting point for answer quality.

**Does it test one subagent?** Keep it. After a fold it becomes the skill's own eval, pointed at the main agent.

**Is it one shared set with tags or groups?** Treat each group as that subagent's slice, and read the slice on its own after the fold.

**Does it measure routing accuracy, whether the right subagent was picked?** Leave it unchanged while a router exists, but do not compare designs with it. A single loop has no route to grade.

**Is it a dataset with no runner?** Note it, and build a runner only if the dataset would become part of the main metric.

**Did the search find nothing?** That is not a reason to stop. Write "none found, built in this step" and move on to building.

The findings belong under "Evals" in `single-loop/PLAN.md`, along with any gaps, for example a common path that has no task or a rule that nothing checks.